**Questions for reviewing a Bedrock agent's tool configuration**

These checks apply to `anthropic_beta_bedrock_agent`, the Anthropic Terraform provider's resource for a Managed Agents agent on Amazon Bedrock. They cover `mcp_toolset`, which configures tools from an MCP server, and `memory_toolset_20261030`, which configures the memory tools.

**Which permission policy names are valid?** The `permission_policy` blocks under `tools.mcp_toolset.configs`, `tools.mcp_toolset.default_config` and `tools.memory_toolset_20261030.configs` each accept `always_allow`, `always_ask` and `auto`. All three are optional attribute objects for which the schema lists no nested fields, as in this line:

```terraform
permission_policy = { auto = {} }
```

**Does a memory entry need `type`?** It does not. When a `tools.memory_toolset_20261030.configs` entry includes the `type` string, the value has to equal that entry's `name` and comes from the same seven memory tool values. An entry named "memory_read" with a `type` of "memory_str_replace" breaks the rule.

**What applies when the memory toolset's `default_config` is not specified?** The defaults are `enabled` true and `permission_policy` `always_allow`, applied to all tools in the set.

**Are MCP tools on when `default_config.enabled` is unspecified?** They are, because the attribute defaults to true.

**Does a change delete a default setting?** Taking the memory toolset's `default_config`, or the MCP toolset's `default_config.enabled`, out of the configuration leaves the current value in place. The reviewer should also check whether the change edits or moves that list entry, since either action can reset the value.